**Word budgets for valuing a company in an initiation report**

The largest word range among the valuation parts, 300-500 words, goes to Price Target & Recommendation. Discounted cash flow (DCF) Analysis and Comparable Companies each get 300-400 words. Valuation Reconciliation gets 200-300, as does Precedent Transactions, which is written only if applicable. The Valuation Methodology heading carries a range of 800-1,200 words. All of this falls on pages 31 to 40, under the title Valuation Analysis, in the report structure that the initiating-coverage skill's Task 5 reference sets out in Anthropic's anthropics/financial-services repository.